Sellers on a secondhand clothing marketplace snap a picture of a jacket and add a few typed words. The developer wants a title, a category, and a description generated from both, and a product manager also asks for a cleaned-up version of the photo.

Claude Haiku 5.5 (`claude-haiku-5-5` on the Claude API) covers the first request, since it accepts text and images as input. Its output is text, so it can write the listing but doesn't return an edited picture. Photo cleanup needs a separate tool.

Dates matter for brand-new fashion lines. Claude Haiku 5.5's training data cutoff is June 2026, and so is its reliable knowledge cutoff, the date through which its knowledge is most extensive and reliable. Details of later collections are best supplied in the prompt.